**Isn't Claude's response time entirely a function of how I write the prompt?**

The prompt is one factor among several. Latency is the time that the model takes to process a prompt and generate an output. Factors that can influence it include:

- the size of the model
- the complexity of the prompt
- the underlying infrastructure that supports the model and the point of interaction

These are examples, and the list isn't exhaustive. Rewriting a prompt addresses only the second item. Choosing an appropriate model is also one of the most direct ways to reduce latency on the Claude API, and Claude Haiku 5.5 offers the fastest response times for speed-critical applications.